**Q: For the review crew's enforce mode, I believe "Require branches to be up to date before merging" is needed rather than optional. Correct?**

Correct. Enforce mode of the pull request review crew (`pr-review-crew` in anthropics/claude-quickstarts) needs branch protection or a ruleset on the default branch that does two things: it requires the check `review-crew / people` with GitHub Actions as its source, and it turns on "Require branches to be up to date before merging".

The reason lies in how the crew decides the number of approvers. It counts people from GitHub's list of the pull request's changed files. A branch that is behind can merge changes that this list does not show, such as edits to a file that an earlier merged commit moved.